**MacOS-MCP minimum requirements**

MacOS-MCP, the MCP server for macOS desktop interaction in the Claude marketplace, has four minimum requirements. The machine needs Python 3.11 or higher and macOS 12 or higher. The UV package manager must be present. Finally, Accessibility permissions have to be granted to the terminal or application that runs the MCP server.